Programmatic tool calling on the Claude API exposes your tools to Claude's code as async Python functions, provided the tools allow a code execution caller through `allowed_callers`. The code awaits them with top-level `await`, and it can run several in parallel using `asyncio.gather`. For a tool named `query_database`, code in the container could look like this:

```python
west, east = await asyncio.gather(
    query_database({"sql": "<sql>"}),
    query_database({"sql": "<sql>"}),
)
```